**Q: Hi! Our services all live inside a VPC, and the network folks asked how we'd connect from there to Claude Platform on AWS. Is there a supported AWS option?**

There is: AWS PrivateLink is supported for connecting your VPC to the Claude Platform on AWS endpoint. Claude Platform on AWS is the offering that Anthropic operates, with AWS providing authentication, IAM-based access control and AWS Marketplace billing. Its base URL has this form:

```
aws-external-anthropic.{region}.api.aws
```

Give your network team that name so that they target the right service. The Amazon Bedrock offerings are separate products with their own base URLs, `bedrock-mantle.{region}.api.aws` and `bedrock-runtime.{region}.amazonaws.com`.